The replay check for Claude Managed Agents workload authorization grants (agent-identity JWTs, in beta by request) looks at `jti`, the grant's unique ID. If the authorization server has already accepted a grant with the same `jti`, for example `K7QZ3M2XVBN4WJ5RT6YHCD2PLE`, it issues no access token for the new request. This check runs on every grant, alongside the other required checks.